If fast mode disappears when you change to Fable 5.2 in Claude Code, it wasn't enabled while Fable 5.2 was in use, for instance because you turned it on with Opus 5.5. Getting the higher speed there means running `/fast` with Fable 5.2 selected. Later sessions on the Anthropic API remember this, and the memory ends when you disable fast mode or enable it with a different model. With per-session opt-in configured, the choice doesn't carry over, because each session resets fast mode.